To give an agent a directory of memories that it can read and write, attach a memory store to the agent's session through `resources[]`, which mounts the store as that directory. The store itself is a named container holding agent memories, and its scope is a workspace. The object is called a `memory_store`, and in the Anthropic Terraform provider the resource that manages it as code is `anthropic_beta_memory_store`.